A business school student writing about fast software rollouts assumes that a launch finished within weeks must have had few conditions to satisfy. Harvey's deployment of Claude is a counterexample. Harvey, the legal AI company serving law firms and Fortune 500 enterprises, integrated Claude into its platform in under a month, and Anthropic's case study says the deployment had to meet stringent enterprise requirements. It lists three. The first was security and privacy standards. The second was strict compliance protocols. The third was rolling out significant capacity across multiple regions, in accordance with local data processing requirements. The case study attributes the swift implementation to Harvey's technical capabilities together with Anthropic's support throughout the process.